**Q: One of my agent's sessions has gotten huge. If I compact it instead of starting over, I keep all the detail, correct?**

That's mistaken: compaction loses detail too. Anthropic's "Building always-on agents" guide gives two options when a session (the transcript of messages and tool calls) becomes too long. You can compact the older messages, which turns the older transcript into a summary, or you can start a new session. The guide says both approaches lose detail. Its advice is that anything that needs to persist should be saved to memory along the way. In this design, memory has its own durable store, such as a directory of files mapped to a database or object store, and it carries over between the agent's runs.